Instructions common to every user and details belonging to one session need different positions when a Claude API application uses prompt caching. A writing assistant, for instance, puts its permanent editing rules first, ahead of any breakpoint set with `cache_control`. The draft loaded for the current session comes next and is cached for that session. Reversing the two would place changing bytes in front of the fixed rules, which are meant to form the global prefix.